"How long will this artifact remain relevant?" is the question the Claude Code team asks before Claude builds an artifact, to decide whether it is ephemeral or living. A living artifact, one that a team depends on, needs an owner and upkeep, and the team often hands the upkeep to Claude through a routine, which is a task Claude runs on a schedule. An ephemeral artifact, which nobody will open next week, does not need that level of attention. Kevin Martin describes the practice in a December 16, 2026 claude.com article.